Nadia, a solo developer, uploaded a test revision of her recipe-formatting skill and wants it removed before lunch. She has an Anthropic API key and a terminal open, and she would rather not write a program for a single call.

One curl command to the Claude API's Delete Skill Version endpoint does it. With `SKILL_ID`, `VERSION` and `ANTHROPIC_API_KEY` set in her shell, she runs:

```bash
curl https://api.anthropic.com/v1/skills/$SKILL_ID/versions/$VERSION \
    -X DELETE \
    -H 'anthropic-version: 2026-10-21' \
    -H "Authorization: Bearer $ANTHROPIC_API_KEY"
```

The `-X DELETE` option sets the HTTP method, and the key travels as a bearer token in the `Authorization` header. This request does not carry the `skills-2025-10-02` beta header, so `VERSION` is the version ID and not a timestamp. A 200 response whose `type` is `"skill_version_deleted"` confirms the deletion.